Tracking `thinking_tokens` across a sample of real traffic reveals what a change to adaptive thinking did. That field, found in a Claude Messages API response's usage, counts the tokens Claude spent thinking, and adaptive thinking is the mode where Claude sets that amount for each request. The recommended check happens before release: send the same requests once with the change applied and once without it.